**Trimming the model list breaks a morning report**

An administrator at a company on the Enterprise plan tidies up by turning off models she believes nobody uses, including Claude Sonnet 5. The next day, the sales team's scheduled Slack report fails: Claude says a permission check blocked its call to an external API. Oddly, another team's scheduled task still completes.

On the Enterprise plan, an admin can turn a model off for the whole organization. Claude Tag's permission checker, which reviews each action in channel sessions and routines under auto mode, runs on Claude Sonnet 5 even when the work uses another model. While Claude Sonnet 5 is off, the checker blocks actions it would otherwise allow, in channel threads and routine runs alike.

One exception can explain the surviving task: actions that an auto mode allow rule names still run. Turning Claude Sonnet 5 back on fixes the blocking.